A cost estimate for a Claude tool-call loop has to count reasoning both as output and as input. Suppose Claude thinks after the first tool result and then makes several more calls. That reasoning is charged as output when it is generated, and it is charged as input during the remainder of the turn. The same billing rule holds for each later round. The feature that produces these rounds between tool calls is interleaved thinking, which is part of adaptive thinking.